**Spans on the laptop, silence in the container**

A comic-book cataloging tool prints OpenTelemetry spans on the developer's laptop. The deployed container gets answers from Claude and emits no spans from the Anthropic Python SDK.

Three things can cause this. First, the environment variable `ANTHROPIC_OPEN_TELEMETRY` may be set to `false`, which turns spans off, so inspect the container's environment. Second, the image may lack the install that tracing expects:

```bash
pip install --upgrade anthropic
pip install opentelemetry-sdk
```

The second command is for applications that don't use the OpenTelemetry SDK yet. Third, the tracer provider, the object that creates spans and passes them to your exporter, may be registered too late. It has to be in place before the first call:

```python
from opentelemetry import trace
from opentelemetry.sdk.trace import TracerProvider
from opentelemetry.sdk.trace.export import ConsoleSpanExporter, SimpleSpanProcessor

provider = TracerProvider()
provider.add_span_processor(SimpleSpanProcessor(ConsoleSpanExporter()))
trace.set_tracer_provider(provider)
```